One shell function for two downloads is what a developer at a theater box-office vendor wants: the signed summary of Anthropic's access-event log, and the public keys for checking it. The question is whether the two calls differ.

Both are endpoints of the Access Transparency transparency log (beta) in the Compliance API, and they take identical headers: `x-api-key` with a Compliance Access Key, and `anthropic-version`. The key needs the `read:compliance_activities` scope.

```bash
for path in checkpoint keys; do
  curl --fail-with-body -sS \
    "https://api.anthropic.com/v1/compliance/transparency_log/$path" \
    -H "x-api-key: $ANTHROPIC_COMPLIANCE_ACCESS_KEY" \
    -H "anthropic-version: 2026-10-21"
done
```

The difference is in the response. `GET /checkpoint` returns `text/plain`, a C2SP signed note, while `GET /keys` returns JSON. The function can share the request code but needs two parsers. A parent-organization key must also pass the `organization_id` query parameter, naming one child organization.